**A Viewer token should be enough for the Grafana (self-hosted) plugin to create alert rules, right?**

No, Viewer only gets you read access. In the Grafana (self-hosted) plugin for Claude Code, the Viewer role provides read access and the Editor role enables write operations. Creating an alert rule writes to Grafana, so it calls for Editor. A Viewer role is suited to reading, for example searching dashboards or listing datasources. Whichever role you choose, the plugin has two requirements: Docker, and a Grafana service account token. Docker is where the plugin runs the official `grafana/mcp-grafana` image.